Two kinds of slide work land on an account director's desk at an advertising agency. Sometimes she has a fresh idea that she can only describe in words. At other times she needs a client report in which the figures must match her data exactly.

The Pitch plugin for Claude offers a way to build each, according to its marketplace listing. In the first, Pitch creates whatever she describes in the style of her template, which suits the fresh idea. In the second, Pitch fills in variables from her data, an approach that the listing says gives "precise results" and that suits the client report. The plugin's tool list includes both `create-presentation` and `create-presentation-with-variables`. Her choice for each job is between describing the deck and supplying data for the variables.